**Weird one: last week I could inspect the Claude Office add-in on my Mac, and today it's gone. I didn't change anything. Could an Office update have undone it?**

That is a known gotcha. According to the claude-for-msft-365-install plugin's debug command, Office updates on macOS silently reset the `OfficeWebAddinDeveloperExtras` setting, which is gate 1 of the three needed for Safari Web Inspector and the one that puts **Inspect Element** in the task pane's right-click menu. The fix is to quit the Office app and re-run the `defaults write` commands:

```bash
defaults write com.microsoft.Excel OfficeWebAddinDeveloperExtras -bool true
defaults write com.microsoft.Powerpoint OfficeWebAddinDeveloperExtras -bool true
defaults write com.microsoft.Word OfficeWebAddinDeveloperExtras -bool true
```